**A delivery-notes summarizer that can't find its model on Google Cloud**

Every evening a courier company condenses drivers' delivery notes with Claude Haiku 4.5, called through Claude Models on Google Cloud (Google managed). The developer who set it up picked an endpoint tied to a single region. Swapping the model to Claude Sonnet 5.6 while keeping that address doesn't work.

The endpoint type is the cause. On Claude Models on Google Cloud (Google managed), regional endpoints don't serve Claude Sonnet 5.6, so the summarizer has to call a global endpoint or a multi-region endpoint instead. This is a breaking change for code that starts from Claude Sonnet 4.6, Claude Sonnet 4.5, Claude Sonnet 4 or Claude Haiku 4.5. Anyone moving from one of those four models on this platform should change the endpoint along with the model.